# Why some Access Transparency events have no leaf index

The Compliance API's Activity Feed, `GET /v1/compliance/activities`, links events to the organization's transparency log through one integer, `transparency_log_leaf_index`. The log is a beta, append-only, signed record, and a leaf is one event's entry in it. Only `anthropic_access` and `cmek_preserve` events can have the field. No other activity type ever does. An event that has no leaf omits the key instead of setting it to `null`, though a careful verifier gives both the same treatment.

Consider an organization that enrolled in Access Transparency before the transparency log was introduced, later un-enrolled, and then enrolled again. Its history divides into periods:

| Period | Index on events |
| --- | --- |
| Before enrollment | Absent |
| Enrolled, log not yet created | Absent |
| Enrolled, log exists | Present |
| Between un-enrollment and re-enrollment | Absent |
| Re-enrolled, log exists | Present |

The absences come from just two causes: the organization was not enrolled, or the event was recorded before the log was created. An event without an index that is dated after the log's creation and within an enrolled period is not expected.

The order of operations explains that expectation. While the log exists and the organization is enrolled, each event is appended to the log first and served on the feed afterward. A fault might stop the feed from obtaining the index, and in that case the feed holds the event back instead of showing it without the field. Nothing is lost during the delay, because the event already sits in the log. It reaches the feed with its index once the fault is remediated. A fault of this kind therefore shows up as a late event, not as an event with a missing key.